A small studio building an interactive fiction app wants declined prompts retried elsewhere, but nobody wants to maintain a table of which backup model suits which kind of decline. Default routing, part of the server-side fallback beta on the Claude API, does this job. Send the `server-side-fallback-2026-07-01` header and this field:

```json
"fallbacks": "default"
```

When a safety classifier refuses, the category of that refusal picks the fallback model. Anthropic defines this routing separately for each model and may change it.

The trade-off is control. A string value gives you no per-model entry, so there is nowhere to set options for the backup attempt. If the studio later wants its own `max_tokens` or `thinking` on the backup, it has to replace `"default"` with a list that names the models.